Claude Desktop leaves the Code tab's Bash sandbox off when a Claude apps gateway serves it an egress allowlist containing `*` without also serving `allowedWorkspaceFolders`. By default that allowlist comes from `sandbox.network.allowedDomains` in the matched policy's `cli` or `code` block. To give Claude Desktop a different list, use `coworkEgressAllowedHosts` in the policy's `desktop` block (gateway server on Claude Code v2.1.232 or later). The gateway then uses that value instead of the derived one, rather than merging the two.